Oleg is writing a Python loop that prints the references behind each part of an answer from his library's lending-policy assistant. His draft assumes that every piece of the reply has references attached, including friendly lead-ins and closing remarks.

That assumption is wrong for the Claude API's citations feature. In a citation-enabled response, not every text block has citations. In the Claude Cookbook's example with `claude-sonnet-5-5`, the opening and closing blocks had none, and only the middle block did. The Cookbook's Python code therefore makes two checks before looping:

```python
for content in response.content:
    if content.type == "text":
        if hasattr(content, "citations") and content.citations:
            for citation in content.citations:
                print(citation.cited_text)
```

The first test keeps only text blocks. The second confirms that the `citations` attribute exists and is not empty. Oleg should still display `content.text` for the uncited blocks, since they are part of the answer.